Guessing a Claude API endpoint's pagination scheme from one boolean in its response is unreliable. A client might see that flag and conclude that the next request needs `after_id` or `before_id`, yet the endpoint may expect a `page` cursor copied from `next_page`, as most Claude Managed Agents (beta) lists do. The flag, `has_more`, comes back from the `after_id` / `before_id` endpoints and from some, though not all, `page`-scheme endpoints. Checking the endpoint's reference page settles which fields apply.